**I plan to leave a Claude Managed Agents session working overnight on Claude Platform on AWS, with nobody sending it anything. Will it keep going until morning?**

Only if the unattended stretch fits within 6 hours. On Claude Platform on AWS, a Claude Managed Agents session can work autonomously, meaning with no user events arriving, for 6 hours at most. Past that point the session needs to be reauthenticated before it carries on.

Reauthenticating takes one step: send the session any event with the user role. No particular kind of user-role event is required. This reauthentication rule is one of the ways Claude Platform on AWS differs from first-party Claude Managed Agents, so account for it when you move a long-running job from the first-party service.